An agent that drafts restaurant menus from supplier price lists produced a strange result overnight. The developer on duty starts writing a throwaway script to dump and pretty-print everything the agent did, just to see where it went wrong.

That script is unnecessary. Claude Managed Agents has a session viewer in the Console, which lets him inspect and debug a session with no code and without parsing the event stream himself. The path is the Console sidebar, then **Managed Agents**, then **Sessions**. From the list he opens the overnight session and reads its transcript, including tool calls with their inputs and results. It is the place to look first when debugging.

Access is limited by role: only Developers and Admins can use the viewer. A colleague from the menu team who holds neither role cannot open it.